**Q: What exactly is Claude for Google Workspace? Is it a separate app I'd have to switch to?**

It is not a separate app. Claude for Google Workspace is an add-on, currently in beta, for using Claude in three Google Workspace apps: Google Docs, Google Sheets and Google Slides. There are two ways to work with it. You can bring Claude into those apps and have it draft, analyze and build in whichever file you have open, or you can work on your files directly in Claude. With the first approach, the document, spreadsheet or deck in front of you is where the work happens.